Claude Haiku 3, identified in requests as `claude-3-haiku-20240307`, is retired on the Claude API and no longer available for use. Anthropic announced its deprecation to developers on February 19, 2026, and the model was retired on April 20, 2026. Applications that relied on it should move to the recommended replacement, `claude-haiku-4-5-20251001`.